**Which Anthropic-specific headers can I put on a request that lists Message Batches, and must I send them all?**

Three are defined for the List Message Batches endpoint of the Claude API (`GET /v1/messages/batches`, in the beta API reference), and the reference marks each of them optional. `anthropic-version` is a string, such as `2026-10-21`. `anthropic-beta` is an array of `AnthropicBeta` values. `anthropic-workspace-id` is a string. A typical direct call to the Claude API sends only the first of the three, together with the credentials:

```bash
curl https://api.anthropic.com/v1/messages/batches \
    -H 'anthropic-version: 2026-10-21' \
    -H "Authorization: Bearer $ANTHROPIC_API_KEY"
```

The equivalent example request for Claude Platform on AWS also sends `anthropic-workspace-id`, set to the value of `$ANTHROPIC_AWS_WORKSPACE_ID`.